`isError` is an optional boolean on `CallToolResult`, the object a server returns for a `tools/call` tool invocation in Model Context Protocol (MCP) version 2026-07-28. It states whether the tool call ended in an error. When the field is not set, it is assumed to be false, which means the call was successful.

```ts
isError?: boolean;
```